Thin spend or a brief run leaves a campaign too early to judge, and too early to serve as grounds for moving budget. In that case Claude is told to say so and to name the date when the results will be worth reading. That date is worked out from two inputs: the campaign's own dates and the local time supplied to Claude. The instruction is part of the `marketing-campaigns` skill of the Claude Commerce Agents merchant agent.